An analyst at a small investment firm, Dmitri has been asked to size up a budgeting app before a meeting with its founders. He needs a rough sense of how many people download it, what it earns, where it ranks, what users complain about and how it advertises.

The ASOSpy plugin in the Claude marketplace addresses each of those points. According to its listing, it lets Claude find apps and read installs and revenue estimates, top charts, keyword research, user reviews and ad data, all for the App Store and Google Play through the ASOSpy MCP server.

Dmitri can have Claude find the budgeting app first, then read its installs and revenue estimates. Top charts speak to ranking, user reviews to complaints, and ad data to advertising, while keyword research covers search terms. The listing says "estimates," so his notes should label those figures that way.